An administrator who wants to fix how tools from plugin-provided MCP servers are approved in Claude Desktop on 3P should begin by updating all devices. Versions of the app older than 1.8089.0 disregard the relevant list, so those machines would run with none of the intended locks in force. Once the fleet is current, the locks go into an array of objects under the managed-configuration key `orgPluginSettings`, which the app shows as "Organization plugin settings".